Five times Pro's usage, both per five-hour period and per week, is what an individual gets by subscribing to the Claude Max plan. A Pro user who keeps reaching limits in the middle of long work can therefore gain a fivefold allowance in each window by moving up. When even that amount is too small, the plan Anthropic points to for more usage is Claude Ultra.